**A ticket label and a ticket reply need different graders**

A Claude app that sorts support tickets into a fixed list of categories has few possible outputs, so code can compare the label with the expected one at no cost and with the same result every run. The same app's written reply to the customer could be worded correctly in many ways, and a string match would end up testing phrasing. The label suits a programmatic check, the family that also covers substrings, JSON schema validation, compilation and tests. The reply calls for a model judge.